A chief information security officer has three worries: a backlog of flaws in the company's code, the open source components that developers pull in, and what AI agents can see and do.

Three security products in the Claude Marketplace address these, going by their own listings. Checkmarx offers Claude-powered agents, built for security and engineering teams, to find, prioritize and fix vulnerabilities faster. Chainguard secures the software supply chain and calls itself "the trusted source for open source, built for engineers and AI agents." Cyera's listing says to "Secure your agents from the data layer up." She can match Checkmarx to the backlog, Chainguard to open source and Cyera to agents, then evaluate each at claude.com/marketplace.